A subtitling studio has already decided to spend next month refining the prompt of its Claude-powered caption translator, scoring each revision. The lead would ship a revision that gains five points. Her draft test set is 25 clips, chosen because they are quick to review.

Iterating against an eval's score is called hill-climbing. When it is planned in advance, the `/claude-api build-eval` workflow sizes the input set against the change to be detected as well as against reviewability. The check places the pass-rate's noise floor, about `1/sqrt(n·reps)` for `n` cases and `reps` repetitions, next to the improvement that the developer would act on.

Running 25 clips twice each gives about ±14 points, far larger than five. The studio should raise cases or reps now. Learning after several paid rounds that the eval couldn't have seen the win is the expensive alternative.